Rafael maintains a small script that posts a note to his team's chat whenever Claude Code finishes a job. He wants the note to include what Claude said last, and he would rather not dig through transcript files to find it.

Claude Code 2.1.47 gave him a direct route. That release added a field named `last_assistant_message` to the input that Stop and SubagentStop hooks receive. The field holds the final assistant response text, so a hook can read it without parsing transcript files.

Rafael runs his script as a Stop hook and takes the text from `last_assistant_message` in the hook input. If he also wants notes from subagents, a SubagentStop hook gets the same field.